**A wait of about 30 seconds on the first eval run**

A wait of roughly 30 seconds is expected the first time a full dataset goes through a simple Claude evaluation pipeline. Claude Academy's course "Building with the Claude API" gives that approximate figure for Claude Haiku (no version is specified) and leaves performance optimization for later lessons. The Python code being timed is `run_eval`, whose loop hands each test case in turn to `run_test_case`, the function that calls Claude and scores the result.

```python
def run_eval(dataset):
    results = []
    for test_case in dataset:
        result = run_test_case(test_case)
        results.append(result)
    return results
```